Before rolling out a new plugin to her research group, a lab manager named Ingrid wants to know exactly which operations an agent gets for storing, finding and clearing remembered facts.

For the Meko plugin in the Claude marketplace, which extracts facts from AI conversations into searchable memory, eight tools deal with memory:

```
memory_add
memory_search
memory_get_all
memory_get_by_id
memory_update
memory_promote
memory_delete_by_id
memory_delete_all
```

Going by the names, memory_add puts entries in and memory_update changes them, while memory_search, memory_get_all and memory_get_by_id read them back. Two tools remove entries: memory_delete_by_id and memory_delete_all. The eighth is memory_promote. Every memory tool in Meko begins with the memory_ prefix, which makes the group easy for Ingrid to pick out from the plugin's conversation and datapack tools.